**A managed source that arrived but wasn't selected**

A policy can be delivered to a developer's machine and still not be the one Claude Code picks. `/status` reports two versions of this situation. If a different managed source was chosen, Claude Code v2.1.242 or later lists the passed-over one under `Skipped sources`. If the developer is signed in to an Enterprise Admin Console organization and a portion of the unselected source's settings still takes effect next to the organization's, v2.1.336 or later lists it under `Partly applied sources`.